Kwame is about to publish a connector for his company's Jira setup and is torn between several labels, some with capital letters and one with "v2" at the end. He also wonders whether the npm package and the running server should be called different things.

The SDK v2 guide in Anthropic's mcp-builder skill gives a single pattern for a TypeScript MCP (Model Context Protocol) server. Both the package and the server are named `{service}-mcp-server`, in lowercase, with hyphens and with no version numbers. Its examples are `github-mcp-server` and `jira-mcp-server`.

Kwame therefore puts `jira-mcp-server` in the `name` field of package.json and passes the same string to the server constructor, where the version has a field of its own:

```typescript
const server = new McpServer({ name: "jira-mcp-server", version: "1.0.0" });
```